**Telling a Claude Agent SDK agent what role and style to follow**

To tell an agent that it is a senior Python developer who should always follow PEP 8, you write a custom system prompt. The Claude Agent SDK takes that text as a string field in the agent's options. TypeScript calls the field `systemPrompt` and places it in the `options` object given to `query`:

```typescript
options: {
  allowedTools: ["Read", "Glob"],
  permissionMode: "acceptEdits",
  systemPrompt: "You are a senior Python developer. Always follow PEP 8 style guidelines."
}
```

Python users pass the same text as `system_prompt` inside `ClaudeAgentOptions(...)`.